**Q: I know Zoom Apps SDK methods have to be declared in `config()`, but event listeners are exempt, aren't they?**

They aren't exempt. The zoom-apps-sdk skill in the partner-built Zoom plugin for Claude states that only APIs listed in `config({ capabilities: [...] })` are available, that calling an unlisted API throws an error, and that this is also true for event listeners. An app that listens for `onAuthorized`, the event that delivers the In-Client OAuth result, therefore lists it next to the methods it calls:

```javascript
await zoomSdk.config({
  capabilities: [
    'getUserContext',
    'authorize',
    'onAuthorized'
  ],
  version: '0.16'
});
```

With this configuration, a call to an unlisted method such as `shareApp()` would throw. Listed capabilities must also match the OAuth scopes enabled in Zoom Marketplace.